**Porting a multiagent setup to Amazon Bedrock**

A Claude Managed Agents (beta) team that uses an advisor model and background workflow runs cannot be reproduced as is on Amazon Bedrock. Advisors are not offered there, and the one accepted delegation format is the older `{"type": "coordinator", "agents": [...]}`, which cannot start workflow runs. Outside Bedrock, the newer `multiagent_20261001` type is the route to those features, provided requests carry the beta header `managed-agents-2026-04-01`. A rejected type is something to report to the user; altering the headers the code sends is not the fix.